**Auditing who looked at organization invites**

Looking at organization invites is logged in the Claude Compliance API, and GET `/v1/compliance/activities` separates two cases. When a single invite was viewed, the feed names it by its tagged ID in `invite_id`, on an activity of type `org_invite_viewed`. When invites were listed, the activity type is `org_invites_listed`, which has no `invite_id` field. The `actor` on each activity identifies the party behind the view or the listing.